Lower memory use or built-in accumulation: that is the trade-off when streaming a Claude response from Python. A program that handles events one by one and needs no assembled result can save memory, since the Anthropic Python SDK skips building the final message when `stream=True` is passed to `client.messages.create(...)`. A program that wants accumulated text, the finished message or SDK-specific events should open the helper, `client.messages.stream(...)`, instead.

```python
import asyncio
from anthropic import AsyncAnthropic

client = AsyncAnthropic()


async def main() -> None:
    async with client.messages.stream(
        max_tokens=1024,
        messages=[{"role": "user", "content": "Write a haiku about rain."}],
        model="claude-opus-5-6",
    ) as stream:
        message = await stream.get_final_message()
        print(message.to_json())


asyncio.run(main())
```